**Q: We're about to connect our Claude subscription to a Claude Console organization to get the included API credits. Will that bump our usage tier at all?**

Yes, linking sets a minimum tier. Once a Console organization is linked to an eligible Claude Max, Ultra, or Team plan, it moves up to at least the Start usage tier. When the organization's monthly included credits exceed $200 USD, the minimum becomes the Build tier.

The threshold is "over $200 USD", so Max ($100 USD) and Ultra (exactly $200 USD) guarantee Start. A Team plan with three Standard seats and two Premium seats pools $260 USD a month, which qualifies for at least Build.